The owner of a small architecture firm on the Claude Team plan opens the usage report and finds a row she doesn't recognize, while the Chat row has shrunk. She worries that the firm is being charged in a new way.

The row is Chat and Cowork unified, the reporting line for the new unified Claude experience, which joins chat and Cowork in one conversation on web, desktop, and mobile. Once a member has access to that experience, their chat and Cowork usage is reported under Chat and Cowork unified and no longer under Chat or Cowork. It works like a new folder for the same work: only the filing place changes. Moving usage to this line doesn't alter how it's counted or billed, so the new row is a relabeling she can read alongside the old ones.